**Code review: a background test hook for Claude Code**

The change adds an async hook, which is a Claude Code command hook that runs in the background, to launch a test script after every `Write` tool call:

```json
{
  "hooks": {
    "PostToolUse": [
      {
        "matcher": "Write",
        "hooks": [
          {
            "type": "command",
            "command": "/path/to/run-tests.sh",
            "async": true
          }
        ]
      }
    ]
  }
}
```

The configuration is valid, and Claude will carry on immediately while `run-tests.sh` executes. Three assumptions in the pull request description need correcting.

**"The script returns `decision` to halt Claude when tests fail."** That won't happen. An async hook has no control over Claude's behavior: `decision`, `permissionDecision`, and `continue` are all without effect, because the action is already over by the time the response exists. A hook that has to block must not be async.

**"We'll add a `timeout` later to cap slow runs."** Claude Code stops enforcing `timeout` once an async hook is running in the background, so the field would not cap this script. Enforcement does remain for hooks run with `asyncRewake`, the option under which an exit code of 2 wakes an idle session immediately.

**"Our scripted `claude -p` runs will collect the results afterward."** Results reach Claude only while the session is alive, and the end of a `claude -p` session kills any async hook still in progress. A long test run could be cut off partway. If the work must survive past the session, have the hook start a fully detached process.